Two Claude Code sessions have been answering each other for many rounds, and then a message no longer arrives even though `/list-agents` still runs. A long back-and-forth of this kind can pause or stop. The remedy is a prompt from you, typed into the session that was sending, which gets the cross-session messaging exchange going again.